A documentation generator asks Claude for very long manuals. Its logs show different kinds of trouble: some answers stop at the length limit, some run out of time on the server, and sometimes the follow-up attempt itself fails. One generic retry routine handles them all.

Resumable Messages, a beta feature that a Messages API request can enable, gives two streaming cases their own recovery steps:

- **The stream reaches `max_tokens` or the server timeout.** It ends with a stop reason. If the `message_delta` event has a resumption token, the generator can resume the stream. In some cases the server timeout ends in a `timeout_error` instead.
- **The stream fails on a request that sent a resumption token.** The generator sends that request again with the same token.

These steps apply only when the request enables Resumable Messages, so the routine should branch on that first.